An agent that folds several operations into a few tool calls, skips any introduction and ends on a brief confirmation shows the tendencies of a lower effort level. One that lays out a plan first, calls tools more often, summarizes its changes in detail and comments code more fully reflects what a higher level might produce. On Claude models that support it, Claude Sonnet 5.5 among them, the setting behind both the calls and the surrounding text is effort, passed as `output_config.effort` in the Messages API.